No reasoning takes place when a Claude API request to a model such as Claude Opus 4.6 says nothing about thinking. Only Claude 5 and later models and Claude Mythos Preview treat that silence as thinking on; for all other models it means off. Developers who want thinking disabled should not assume every model permits it, because both the ability and the effort levels where it applies differ by model. The setting whose absence produces these defaults is the `thinking` parameter, named `Thinking` in the C# and Go SDKs.